While reading raw stream logs, the author of a spreadsheet formula helper spots a block that opens and closes with nothing inside, right in the middle of an answer. She wonders whether data was lost.

Nothing is missing. Her requests use server-side fallback, a Claude API beta (header `server-side-fallback-2026-07-01`) that retries a refused request on another model in the same call, and the log shows a handover partway through the response. It takes four events, in this order:

1. `content_block_stop` closes the block that was open.
2. `content_block_start` opens a block of type `fallback`.
3. `content_block_stop` closes that block, with no deltas in between.
4. `content_block_start` opens a new block, `{"type":"text","text":""}`.

Since the `fallback` block carries no deltas, her parser should read it from its `content_block_start` event, where `to.model` names the model that takes over.